**The `display: "updates"` thinking setting**

On the Claude API, setting `display` to `"updates"` in the `thinking` parameter asks Claude for progress updates during an agent loop. With this setting, any `thinking` block that contains text is a progress update. The feature is in beta, under the header `thinking-display-updates-2026-08-18`. In the Python SDK:

```python
response = client.beta.messages.create(
    model="claude-opus-5-6",
    max_tokens=16000,
    betas=["thinking-display-updates-2026-08-18"],
    messages=messages,
    thinking={"type": "adaptive", "display": "updates"},
)
```